Tomás builds a web app in VS Code and wants Claude Code to work in a contained environment instead of directly on his laptop. He still wants to edit the same project files in his editor, and he would like the setup to live in the repository.

A dev container fits this. It runs Claude Code inside a Docker container that VS Code, or a compatible editor, manages, with the project mounted in. Tomás defines his own by adding a `.devcontainer/` directory to the repository. The approach requires Docker and takes medium setup effort, and it isolates the full development environment, so Claude Code's file tools, MCP servers, and hooks are inside the boundary along with shell commands. Mounting the project has a consequence: a session that can write to the project directory can change the code in it.